Updating a Claude Tag domain entry is the way to change which of Claude's network requests an allow or block rule matches. Adding an HTTP method is a typical case: the request carries only the `match` fields that change, and the rest stay as they are. Changing the kind of rule is a larger request. Switching an allow entry to a block entry, or a block entry to an allow entry, requires more fields than a match adjustment does. The Claude Tag API is in beta and available to Claude Enterprise organizations only.